The last entry in `messages` is an assistant message when a client resumes a paused Claude API turn, and it should stay last. After the server-side tool loop hits its iteration limit and returns `stop_reason: "pause_turn"`, the client appends that response and resends the request, with no added user text like "Continue." The API already knows to carry on, because it detects the block at the end of the appended response: `server_tool_use`.